# Generated type definitions for Claude Code mods

A Claude Code mod (v2.1.287 or later) is a plugin whose hooks module registers event handlers, called hooks. Hooks reach outside the mod through the mods API, named `$`, and receive the event's input as `e`. Claude Code describes both in TypeScript declaration files that it writes into the mod's `.claude-plugin/types/` directory. It does so when it loads a mod from `--plugin-dir` in an interactive session, and when it loads a mod that Claude wrote for the user. The files match the exact events, methods and elements of the running version, which lets an editor autocomplete and type-check hooks.

The broadest file is `claude-code/index.d.ts`. It declares every event with its input and result, every mods API namespace and method, and the elements each surface can draw. To look up an event or method, search this file for the name, such as `'tool.call'`.

Two files describe tools. `claude-code-tools/index.d.ts` holds the inputs and results of the built-in tools, so a check like `e.tool === 'Bash'` narrows the type of `e`. `claude-code-mcp/index.d.ts` holds the inputs of the session's MCP tools, and it is updated when the mod hot-reloads with a server connected.

Other plugins can add to the mods API. For each plugin that the mod's `plugin.json` lists under `dependencies`, there is a directory named for that plugin, with an `index.d.ts` declaring its additions.

The last file is a `tsconfig.json` with compiler options suited to a hooks module. When a mod has no `tsconfig.json` of its own, Claude Code adds one at the mod's root that extends the generated one. After that, the editor and this command type-check a mod in `./first-mod` without further setup:

```bash
tsc -p ./first-mod
```